**Q: Any real numbers on how much faster message threads make the Claude API?**

The Claude Cookbook's latency optimization notebook, published November 2, 2026, measured it. Message threads (beta, flag `message-threads-2026-08-12`) keep the conversation on the server so later calls skip resending it. The test opened a conversation with scanned pages on Haiku 5.5 at low effort, with thinking disabled and caching on, then timed time to first token (TTFT) on calls after the first.

| Pages | Prompt tokens | TTFT, no thread | TTFT, thread |
|---|---|---|---|
| 4 | 30,165 | 0.61s | 0.40s |
| 8 | 49,209 | 0.82s | 0.48s |
| 16 | 87,297 | 1.27s | 0.63s |

At 16 pages the thread halved TTFT by cutting each request from 22.3 MB to 0.3 KB, and the savings grew with page count. Latency changes with service conditions, so your results may differ.